**A value that breaks the rules, or a key that has been archived**

Two different faults can get a project tags request (beta) rejected by the Claude Admin API with `400`. In one, a value doesn't satisfy the rules for values, and the fix is to replace it with one that does; the code is `invalid_tag_value`. In the other, the fault is the state of the tag key, which has been archived; that case is reported as `tag_key_archived`.